**Q: Do Anthropic's own tools go in a separate request field from the tools I define myself? And what makes some of them "server" tools and others "client" tools?**

There is one field for all of them. On Claude Platform, Anthropic-provided tools are declared in the request's `tools` array, right beside your user-defined tools.

The server and client labels tell you where a call is executed. A server tool, such as web search, runs on Anthropic's infrastructure. A client tool, such as bash, is split between the two parties: Anthropic defines the schema, and your application handles execution. An Anthropic-provided tool is therefore not always one that Anthropic runs, and each client tool you declare needs execution code on your side.